Retry behavior in the Anthropic Terraform provider (`anthropics/anthropic`) has a deliberate gap: most creates that hit a server error or lose their connection aren't sent again. The reason is to avoid duplicates, because the first request might have succeeded. In that case the object exists but isn't in Terraform state, the record of what Terraform manages. Look for the object yourself, and import it when you find it.